**The Firebase plugin for Claude Code: scope and data operations**

The Claude plugin marketplace lists a Firebase plugin at claude.com/marketplace/plugins/firebase. The listing describes it as a Google Firebase MCP (Model Context Protocol) integration. It connects Claude Code directly to Google Firebase, which lets a developer build and manage a Firebase backend from within the development workflow.

*Scope.* According to the listing, five areas of backend work are reachable without leaving the development environment. A developer can work with Firestore databases, manage authentication users, deploy cloud functions, configure hosting and access storage.

*Two databases.* The plugin handles two Firebase data stores, and the listing names different operations for each. For Firestore, the operations act on documents, and there are three of them: get, delete and query. For Firebase Realtime Database, the plugin offers read and write operations. A developer who wants to look up one Firestore document, remove it or search a collection is using the first group, while one who needs to fetch or change a value in Realtime Database is using the second.

*Rules and configuration.* Alongside its data operations, the plugin provides security rules validation and project configuration tools. These apply to how a Firebase project is set up, so the work of checking rules and configuring the project sits in the same development environment as the database work.